# Decision guide: which agents to pause after a restore

On a self-hosted Claude Managed Agents server, a database restore loses the pauses that came after the backup. Which agents an administrator pauses again depends on when the agent list was read. The list is every page of `GET /v1/agents?include_archived=true`, and the agents to note are those whose `status.type` is `pausing` or `paused`.

**Is a server running before the restore?**

- If one is, read the list now. On Kubernetes, read it again right before stopping the servers.
- If none is, start only the new release's servers and read it from them.
- If those can't start, read it after the restore.

**Was the list read before the restore?**

- If so, pause each agent that you noted.
- If not, the restored list is missing any pause newer than the backup. Note the agents that it does show as `pausing` or `paused`, then pause all agents, archived ones included. An agent that you didn't note may be unpaused later only when you're sure that it wasn't paused before the restore.

Workers and applications remain stopped throughout this step.

**Does a session refuse an archive or delete that you are repeating?**

A `running` session rejects both operations. An `idle` session holding a queued message can reject the archive. Choose a pause over an interrupt: pause the session's agent and retry once the agent is `paused`. After an interrupt, the agent can answer a queued message again. If you had read the list before the restore and neither noted nor archived this agent, unpause it after the last archive and delete.